**Q: I've got the ID of one particular memory version from Anthropic's beta memory stores API. Am I right that I can fetch only that one, as long as I also know which store it lives in?**

Yes, that's correct. The operation is called Retrieve a Memory Version, and it is a GET request whose path carries both the memory store's ID and the version's ID:

```
GET /v1/memory_stores/{memory_store_id}/memory_versions/{memory_version_id}
```

Fill in `{memory_store_id}` with the store and `{memory_version_id}` with the version you want. A memory version is the record of one change to a memory, so this call targets a single such record. Dropping the final `/{memory_version_id}` segment gives the path of the list operation for the store instead.